An agency is quoting a maintenance contract for a farm irrigation planner that calls Claude Opus 5.5 along with two other Claude models. To price future upgrade work, the lead developer needs to know where each model stands today and how long Anthropic has committed to keeping it. Her current method is searching old announcements one model at a time.

One page replaces that search. Model deprecations, at https://platform.claude.com/docs/en/about-claude/model-deprecations, publishes lifecycle status and retirement commitments together for every Claude model, so all three lookups happen in the same place.

For Claude Opus 5.5, the status is Active (legacy) and retirement is not sooner than September 22, 2027. That wording gives the earliest possible date, not a scheduled shutdown. She notes in the quote that Claude Opus 5.6 is the current Opus model and the suggested migration target.